**Q: I work in HR, not legal. I've heard a draft from the ai-governance-legal policy-starter skill is supposed to be readable by people like me. Is that so?**

Yes. The policy-starter skill, in Anthropic's claude-for-legal repository, reminds Claude that the AI usage policy it drafts reaches HR, IT and the broader business, not just legal. Claude is told to keep the language plain enough for non-lawyers to follow. The skill puts the exactness elsewhere: "The legal precision is in the `[review]` flags and the sources, not in jargon." The `[review]` flags mark points that still need a decision, and the sources are the model policies, guidance and regulations the draft cites.